# Code review: updating a GitHub Actions federation rule through the Claude API

The change under review posts this body to `POST /v1/organizations/federation_rules/{federation_rule_id}`. The rule trusts GitHub Actions, and its stored `match` contains an audience and a `repository_owner` claim.

```json
{
  "issuer_id": "new-issuer",
  "description": null,
  "match": { "audience": "new-audience" },
  "attributes": { "owner": "claims.repository_owner" }
}
```

**`issuer_id`.** Please remove this line. A rule's issuer is immutable.

**`match`.** This reads as if it patches only the audience, but `match` is replaced as a whole object, and so is `target`. The `repository_owner` claim would no longer be part of the rule. Resend every matcher you want to keep, and remember that all populated matcher fields must pass.

**Tenant identity.** GitHub Actions is a well-known shared issuer, along with GitLab, Buildkite, Terraform Cloud and Google. Rules on these issuers must constrain tenant identity in one of three ways: an identity-bearing claim, a tenant-pinning subject prefix such as `repo:YOUR_ORG/...`, or a CEL condition that references one of those identity claims, such as `claims.repository_owner`. The requirement is re-checked on every update, so an audience-only match does not conform. For older rules whose stored match lacks the constraint, even a rename or description edit has to include a conforming `match`.

**`attributes`.** This map of CEL expressions is not yet supported, and any non-empty value gets a 400.

**`description`.** A `null` here clears the text and stores an empty string. If you meant to leave it alone, omit the field.

Suggested body:

```json
{
  "match": {
    "audience": "new-audience",
    "claims": { "repository_owner": "acme" }
  }
}
```